Anthropic's post-production security programs include standard practices: a public bug bounty program, simulated attacks by a red team, and regular vulnerability scans across its dependencies, secrets, supply chain, cloud posture and containers. Claude plays a large role in these. Deputy CISO Jason Clinton, writing on July 21, 2026, names alert triage and code migrations as the larger changes to monitoring that resulted from Anthropic's AI-native software development lifecycle.